A backend developer at a startup looks after the team's Claude Desktop setup. He wants to deploy the Claude API key centrally and attach extra headers to inference requests. His old notes mention `inferenceGatewayHeaders`, a name that has since changed.

Claude Desktop v1.8089.0 (2026-05-19) added the string key `inferenceAnthropicApiKey` for the Claude API key. The same release listed the object key `inferenceCustomHeaders` for custom inference headers, renamed from `inferenceGatewayHeaders`. These are MDM names for plist or registry deployment. In JSON, for a local file or bootstrap remote configuration, the two settings sit at different depths: the API key is `inference.credential.apiKey`, while the headers are `inference.customHeaders`, outside `credential`.

```json
{
  "inference": {
    "credential": {
      "apiKey": "<string>"
    },
    "customHeaders": "<object>"
  }
}
```

On v1.8089.0 and later he uses the new name, `inferenceCustomHeaders`.